**Can Claude Desktop send Azure AI Foundry traffic through our own gateway instead of hitting the Foundry resource directly?**

It can, in third-party (3P) deployments. Claude Desktop v2.110.0 (2026-09-15) added `inferenceFoundryBaseUrl`, which routes Azure AI Foundry requests through a gateway or proxy that you run, in place of the resource's own endpoint. The routing covers requests from all three surfaces: Chat, Cowork, and Code. The setting takes the same value as Claude Code's `ANTHROPIC_FOUNDRY_BASE_URL`, so if you already point Claude Code at your gateway with that variable, reuse the same value for `inferenceFoundryBaseUrl`.